# A Basic RAG Pipeline with Claude and LlamaIndex

RAG, short for retrieval-augmented generation, means answering a question by first retrieving relevant material from a set of documents and then having a language model respond from it. The Claude Cookbook covers this pattern in a Python notebook titled "RAG pipeline with LlamaIndex," written by Ravi Theja and published on March 1, 2024. Its purpose is document retrieval and question answering, with LlamaIndex as the framework and Claude Opus 5.5 as the language model.

The notebook divides the pipeline into six steps, in this order:

1. Set up the LLM and the embedding model.
2. Download the data.
3. Load the data.
4. Index the data.
5. Create a query engine.
6. Query.

For sample data, the notebook relies on one text file, an essay by Paul Graham. The file comes from the run-llama/llama_index repository on GitHub, is fetched with `wget`, and is stored locally as `data/paul_graham/paul_graham_essay.txt`.

The sixth step puts a question to the query engine, the object built from the index in step five, and prints what comes back:

```python
response = query_engine.query("What did author do growing up?")
print(response)
```

The sample output shown for this call draws on the indexed essay. It reports that the author worked on two main things outside of school before college, writing and programming. On writing, it says he produced short stories that he considered awful, with hardly any plot. On programming, it describes his first attempts in 9th grade on an IBM 1401 used by his school district, working in an early version of Fortran with punch cards.